**First-time install of self-hosted Claude Managed Agents, and I want `runc` from day one. Do I finish the normal install and switch afterward?**

Stop earlier than that. Follow the stack install until you have saved `cma-values.yaml`, the sandbox values file, and halt before the last `helm install`. At that point, check the file's `platform` value: running sandboxes under `runc`, the standard container runtime, requires `eks`, `aks`, or `generic`. Then reserve the sandbox nodes, create the `runc` RuntimeClass, name that class in `cma-values.yaml`, and install the sandbox chart. Use `runc` only if your Kubernetes nodes can run neither gVisor nor Kata, since agents' commands then share the node's kernel, and a flaw in it can give an agent control of the node.